**User approval controls in MCP Sampling**

User approval controls are the first security consideration that the Model Context Protocol (MCP) `2026-07-28` specification lists for Sampling, the deprecated feature that lets servers request LLM completions through clients. Clients SHOULD implement them. The responsibility falls on the client, and the strength is SHOULD, not MUST. Related guidance says applications SHOULD make sampling requests easy to review, allow users to view and edit prompts before sending, and present generated responses for review before delivery.